Which limit governs a file upload made while preparing a session on Claude Managed Agents (beta)? It is not the 300-per-minute cap on create operations, which covers Agents, Sessions and Vaults. The upload goes to an endpoint that follows the Claude API's standard tier-based rate limits. Calls that manage skills are treated the same way. Both the Files endpoints and the Skills endpoints use those standard limits in place of the Managed Agents per-organization request-per-minute limits.